The optional charts in Task 4 (Chart Generation) of the initiating-coverage skill, in the `anthropics/financial-services` repository, number ten. Nine of them run consecutively: chart_19 Customer Acquisition Trends, chart_20 Unit Economics Evolution, chart_21 Product Roadmap Timeline, chart_22 Geographic Expansion Map, chart_23 R&D Investment Trends, chart_24 Sales & Marketing Efficiency, chart_25 Working Capital Trends, chart_26 Debt Maturity Schedule and chart_27 Ownership Structure. The tenth, chart_35 Analyst Price Target Distribution, carries the last number in the series.